**Every turn fails for fast-mode agents on Microsoft Foundry**

When all turns fail for agents that request fast mode on a self-hosted Claude Managed Agents server backed by Microsoft Foundry, check the entry for the standard Claude Opus 5.5 model, `claude-opus-5-5`. Having `fast_supported` set on it produces exactly this failure. The `foundry` provider delivers fast mode through a distinct model, `claude-opus-5-5-fast`. That model handles each request in fast mode and is priced higher than the standard rate.